# How to Start with the Zoom Video SDK for Windows, Step by Step

For developers new to the Zoom Video SDK for Windows, the `video-sdk/windows` skill sets out a quick start path and asks that it be followed in order. The skill ships in the partner-built Zoom plugin in the GitHub repository anthropics/knowledge-work-plugins, and it numbers the steps from 0.

0. Read the overview in `windows.md`.
1. Learn the architecture pattern in `concepts/sdk-architecture-pattern.md`. It has three steps: get a singleton (a shared SDK object), implement a delegate (the class that holds your callback methods), then subscribe and use. The skill claims that understanding this Singleton → Delegate → Subscribe formula lets you implement any feature.
2. Fix build errors with `troubleshooting/build-errors.md`, which deals with SDK header dependencies and the required include order.
3. Implement session join from `examples/session-join-pattern.md`, which provides complete working code for JWT authentication and joining a session.
4. Fix callback issues with `troubleshooting/windows-message-loop.md`. The skill labels this step critical. Callbacks not firing heads its list of most critical issues, and it names the cause as a missing Windows message loop, which it says is behind 99% of issues.
5. Implement video using `examples/video-rendering.md`. The choice here is between the Canvas API, where the SDK renders the video, and the Raw Data Pipe, where your application renders it.
6. Troubleshoot whatever remains with `troubleshooting/common-issues.md`, which supplies a quick diagnostic checklist and error code tables.

The skill also lists outside resources, including the official documentation at https://developers.zoom.us/docs/video-sdk/windows/ and samples at https://github.com/zoom/videosdk-windows-rawdata-sample.